**Comparison: Claude Code and Claude Cowork in one CTO's work**

Anthropic's July 8, 2026 article about Thomson Reuters described how the company's CTO, Joel Hron, uses two Claude products himself. Each serves a different part of a role that sits at the intersection of product, technology, and strategy.

| | Claude Code | Claude Cowork |
|---|---|---|
| Hron's use | He catches up on a codebase he hasn't touched in months. | He pressure-tests ideas. |
| What the article reported | Catching up takes minutes rather than a day. | He adopts the perspective of a CFO or strategy officer. |
| Use elsewhere at Thomson Reuters | Employees get up to speed on code bases and build long-running agents. | Product, operations, and business teams do process automation and light prototyping. |

Of Claude Code, Hron said that it had let him "be far more technical again." The Claude Cowork habit takes him in another direction, toward the viewpoints of finance and strategy executives.

These personal uses sit beside a larger aim for the company's legal products. The article stated that models like Claude Fable 5 are being built around longer-horizon work, better context management and tool calling that stays dependable through an agent's chain of tasks. Hron saw that as the frontier worth pushing on next for work that ultimately has to hold up in court. The article's argument was that professional AI has to function in environments where being almost right is not good enough.